`last_activity_date` respects `filter[]` on the Claude API's List User Activity endpoint (`GET /v1/organizations/analytics/users`, for Claude Enterprise organizations, `read:analytics` scope). The field normally gives a user's most recent active UTC day in the requested window, but on a filtered request only days that match the filter count. With `filter[]=rbac_group_id:{id}`, which scopes results to an RBAC (role-based access control) group, it is the last day the user was active while a member of that group, consistent with the row's other metrics. It is omitted while last-activity reporting is not enabled.